**`agent.compaction` span**

`agent.compaction` is a span of SpanKind CLIENT that Office agents emit once per conversation auto-summarization, fired when the context approaches the window limit. Its attributes are:

- `compaction.pre_tokens`: token count before summarization
- `compaction.post_tokens`: token count after summarization
- `compaction.tokens_saved`: the delta
- `compaction.success`: a boolean
- `compaction.trigger`: currently always `reactive`

The span is part of the traces sent to a custom OpenTelemetry collector, available to Claude Enterprise organizations and to direct-provider deployments (Amazon Bedrock, Google Vertex AI, gateway).